The postmortem-report skill, part of the "Ship Your First Managed Agent" workshop in anthropics/cwc-workshops, specifies four items that the postmortem PDF gives for each root cause. They are a timeline in UTC, the evidence that proves the root cause, what was ruled out, and the fix. A report that identifies more than one root cause supplies the four items for every one of them.